**Q: Why did Claude call `get_expenses` eight separate times in the Cookbook's PTC tutorial? I assumed it could just pass the department and get everything.**

The tool doesn't take a department. In the Claude Cookbook's Programmatic Tool Calling (PTC) tutorial, published November 24, 2025, the mock `get_expenses` function returns the expense line items for one employee in one quarter, and its inputs are `employee_id` and `quarter`:

```json
{"employee_id": "ENG001", "quarter": "Q3"}
```

Department lookup belongs to a different tool, `get_team_members`. With eight engineers on the team, the baseline Python agent, using traditional tool calling and `claude-sonnet-4-6`, had to make one call each for ENG001 through ENG008. That shape is deliberate: the mock expense API was designed to need multiple invocations and return large results, which illustrates the benefits of PTC.